An operations analyst's home-made audit script looks up exception rules for every employee, even though only a few ever overspend. He wants an agent that narrows the list first and checks exceptions afterwards. Programmatic Tool Calling (PTC) on the Claude API supports this, because Claude writes code that calls tools in the code execution environment and can work in several steps, reading one script's stdout before writing the next.

In the Claude Cookbook's Python example (November 24, 2025; Python 3.11 or higher, Anthropic Python SDK >= 0.72), the first script from `claude-sonnet-4-6` covered 8 engineers and printed the 3 who exceeded the $5,000 standard budget. Claude then said, "Now let me check if any of these three employees have custom budget exceptions:" and wrote a second script that called `get_custom_budget` only for these IDs:

```python
exceeded_ids = ['ENG001', 'ENG003', 'ENG007']
```